**Why does our older service see the expiry field on some files but not others?**

*The legacy Java module still sends `files-api-2025-04-14`. Comparing its Claude Files API responses, the expiry shows up inconsistently.*

That matches how the old beta header behaves. Requests that send `files-api-2025-04-14` get a file's expiry field back only when an expiry is set, so files uploaded without `expiresInSeconds` (the upload parameter that sets a lifetime) come back without it.

The Files API is out of beta, and the recommended way to work with expiry in Java is `client.files()` with no beta header, on SDK 2.56.0 or later. There you call `expiresAt()` on the file's `FileMetadata`. It returns an `Optional` that is empty for a file with no expiry.